A plant manager relies on one veteran technician who can hear when a machine is about to break, and that technician cannot stand beside every machine at once. ARIA, short for Adaptive Runtime Intelligence, targets this problem. Idriss Benguezzou and Adam Hnaien, who both have on-the-floor industrial experience, built it, and it won the Best Use of Claude Managed Agents prize at Anthropic's Built with Opus 4.7 Claude Code hackathon. ARIA turns an experienced maintenance engineer's instincts into an AI system that is affordable and fast to set up. It watches factory machines continuously, and the moment trouble appears it generates custom diagnostics and repair plans. Claude Managed Agents handled the project's agent infrastructure.